The Architecture Decision Record (ADR) template of the `/architecture` skill, part of Anthropic's Engineering plugin in anthropics/knowledge-work-plugins, begins with a title line and three fields:

```markdown
# ADR-[number]: [Title]

**Status:** Proposed | Accepted | Deprecated | Superseded
**Date:** [Date]
**Deciders:** [Who needs to sign off]
```

The title carries the record's number and name. Status takes one of four values: Proposed, Accepted, Deprecated or Superseded. A date follows, and Deciders lists who needs to sign off.